**Q: My app calls Claude Sonnet 4.6 through the API. Since it was dropped from the Claude model picker, I assume my API calls are cut off too?**

That assumption is mistaken. Claude Platform (API) was not affected by the December 2026 removal, and Claude Sonnet 4.6 is still available there. What Anthropic removed was the option to choose Sonnet 4.6 in two places: the model selector in Claude (Free, Pro, Max, and Ultra plans, as of December 8, 2026) and the model list in Claude Code (Pro, Max, and Ultra plans, as of December 17, 2026). Neither removal reached the API that your app uses.